Billing clerks at a freight brokerage want their quoting assistant to say which web lookups are still outstanding. The developer hunts through Claude API responses for a "pending" field and finds none.

No such marker exists. When Claude calls a server tool (run by Anthropic) alongside a client tool (run by the brokerage's code), the waiting server call is recognized by a `server_tool_use` block whose `id` has no matching result block in that response. Result blocks point back through `tool_use_id`. In Python, over the response's JSON `content`:

```python
answered = {b["tool_use_id"] for b in content if "tool_use_id" in b}
waiting = [
    b for b in content
    if b["type"] == "server_tool_use" and b["id"] not in answered
]
```

Calls whose result block is already in the same response are complete and need nothing further. With programmatic tool calling, an unanswered `code_execution` block instead represents code that has started and is paused.